**Q: How many IAM permissions does Claude Models on Google Cloud (Anthropic managed) have, and how do I spot the read-only ones?**

There are 74 documented permissions, and together they cover 118 API routes. Routes outnumber permissions because one permission can authorize several routes: `files.get`, for instance, covers both a file's metadata route and its content route.

In short form, a permission is written `resource.verb`. In `messages.create`, the resource is `messages` and the verb is `create`. The read-only permissions are those whose verb is `get` or `list`, such as `models.get` and `files.list`.

Keep in mind that some of the 118 routes might not be available to your organization, so a route having a documented permission doesn't establish that your organization can use that feature.